Dana has been asked to find out whether her firm's Claude extraction prompt works, and she has a blank document and no idea what to do first.

Claude Academy's Introduction to Evals course gives her an order to follow. It builds a minimum viable eval (a small test that models take) for Meridian, a fictional engineering consultancy, in six steps:

1. Choose a grader for each field. A grader is code, a model, or a person that grades an answer.
2. Design the set of cases, each an input with its expected answer.
3. Write down the expected answers.
4. Set up the LLM judge, a second model that checks answers, for the free-text field (Meridian's top risk sentence).
5. Run the models and grade their answers.
6. Hand-grade a sample before trusting the judge.

Dana can apply the same sequence to her own prompt's fields.